**Supplying your own video and audio to the Zoom Video SDK for Windows**

An app that injects its own video passes an `IZoomVideoSDKVideoSource*` in `externalVideoSource`. Injected microphone audio uses an `IZoomVideoSDKVirtualAudioMic*` in `virtualAudioMic`, and a virtual speaker uses an `IZoomVideoSDKVirtualAudioSpeaker*` in `virtualAudioSpeaker`. Video preprocessing is supplied as an `IZoomVideoSDKVideoSourcePreProcessor*` in `preProcessor`. The Windows API reference of the partner-built Zoom plugin, in Anthropic's knowledge-work-plugins repository, places all four pointer fields in `ZoomVideoSDKSessionContext`, the structure given to `joinSession`.